`target` in an Anthropic federation rule names the service account that a matching Microsoft Entra token maps to. The example rule below connects an issuer to that account in a workspace, with the `workspace:developer` scope. Its 600-second `token_lifetime_seconds` governs the returned Anthropic access token, which the SDK refreshes, and has no bearing on the Entra token.

```json
{
  "name": "azure-inference-worker",
  "issuer_id": "fdis_...",
  "match": {
    "audience": "<APP_ID>",
    "claims": { "oid": "9f8e7d6c-1a2b-3c4d-5e6f-...", "tid": "<TENANT_ID>" }
  },
  "target": { "type": "service_account", "service_account_id": "svac_..." },
  "workspace_id": "wrkspc_...",
  "oauth_scope": "workspace:developer",
  "token_lifetime_seconds": 600
}
```